"Work with an analyst who already knows the deal." is the tagline of a finance product on the Claude Marketplace, pitched in its listing as a thought partner built specifically for finance that users reach via Claude. That product is Rogo, which the Marketplace labels a finance research platform and marks as powered by Claude.